**A colleague mentioned two prompt snippets that keep Claude Fable 5.1 from quitting early. Are they alternatives, where I pick whichever I like?**

They're a pair, and the recommendation is to put both in the system prompt. One block begins:

```text
You are operating autonomously.
```

It tells Claude Fable 5.1 not to ask about work already requested and to carry out the next steps it has stated. The other carries this heading:

```text
# Delivering work
```

That block defines the user's request as the scope of the deliverable. Together they mitigate turns that end before the work is done. If you must limit prompt length, the choice isn't arbitrary: use only the autonomy block, the one starting "You are operating autonomously.", because it keeps most of the effect.